`auth.refresh` holds the updated refresh token configuration when the Claude API's beta Update a Credential endpoint modifies an MCP (Model Context Protocol) OAuth vault credential. It has three optional fields. `refresh_token`, 1 to 8192 characters, replaces the stored OAuth refresh token. `scope`, up to 8192 characters, is the new OAuth scope for refresh requests, and an empty string clears the stored scope. `token_endpoint_auth` holds the authentication parameters for the token endpoint.

```json
{
  "auth": {
    "type": "mcp_oauth",
    "refresh": {"refresh_token": "NEW_REFRESH_TOKEN"}
  }
}
```